`error.details.error_code` is a field that an error response from the Claude Tag API (beta, Claude Enterprise only) can hold. It identifies the specific cause where a single HTTP status has several. The errors otherwise use the standard Claude API error shape. A response without the field is handled by its status alone. Before troubleshooting calls made through an SDK or the `ant` CLI, install the latest version of that tool.